Giving a service account the `workspace_admin` role in a workspace from the command line takes one curl request to the Claude API. Put an `org:admin` OAuth access token, not an Admin API key, in the variable used for the bearer header, then send:

```bash
curl https://api.anthropic.com/v1/organizations/service_accounts/$SERVICE_ACCOUNT_ID/workspaces \
    -H 'Content-Type: application/json' \
    -H 'anthropic-version: 2026-10-21' \
    -H "Authorization: Bearer $ANTHROPIC_API_KEY" \
    -d '{"workspace_id": "workspace_id", "workspace_role": "workspace_admin"}'
```

The endpoint this request reaches is named Add Workspace To Service Account.